A platform engineer at a retailer is copying a large Workspace's roster into an internal database. He has stored the first batch of people, but repeating the request only hands him the same batch again. He needs a way to say "continue from where I stopped."

The Claude API's List Workspace Members endpoint has an optional query parameter for this, `after_id`. Its value is the ID of an object that serves as a cursor, meaning a marker of position in the list. When `after_id` is provided, the endpoint returns the page of results immediately after that object.

```bash
curl "https://api.anthropic.com/v1/organizations/workspaces/$WORKSPACE_ID/members?after_id=$CURSOR" \
    -H 'anthropic-version: 2026-10-21' \
    -H "Authorization: Bearer $ANTHROPIC_API_KEY"
```

He sets `$CURSOR` to the `last_id` value from the response he just stored, and the new request returns the batch that follows it.